**How long Inference hooks wait, and how many requests they cover**

An organization that uses Inference hooks may need to know the maximum time spent waiting for a prompt's verdict and what portion of its traffic is inspected. The Compliance API reports both in its effective organization settings response. The maximum wait is a millisecond count named `prompt_verdict_timeout_ms`, and the inspected portion is a percentage from 0 to 100 named `rollout_percentage`. Look for them inside the `inference_hooks_configuration` setting returned by GET `/v1/compliance/organizations/{organization_id}/settings`. That setting is absent unless `inference_hooks_enabled` is true and an endpoint has been saved.